Wei is building an internal inventory for a game studio, and it stores JSON records of many kinds in one table. He needs a way to recognize the records that describe Anthropic API keys, and so far he has been guessing from names that contain the word "key".

The records come from the Admin API's Retrieve API Key endpoint (`GET /v1/organizations/api_keys/{api_key_id}`, Admin API key required), which returns a `BetaAPIKey` object. The example 200 response gives him two better markers than the name. This excerpt shows them:

```json
{
  "id": "apikey_01BcDeFgHjKmNpQrStUvWxYz",
  "type": "api_key"
}
```

In that example the top-level `type` is `"api_key"` and the `id` begins with `apikey_`. Wei should read the top-level `type`, since the nested objects `created_by`, `principal` and `scope` carry `type` fields of their own with different values.